Version 1.x of the `anthropic` Python SDK swapped its HTTP library: `httpx2`, a maintained fork, took the place of `httpx`. Application code feels this change where it builds objects with the old library and passes them to the SDK. To locate such code in a project coming from 0.x, look for the modules that bring in the old library, which means searching for `import httpx` and `from httpx`.